**Who is GitLab in Anthropic's customer stories, and what did it want Claude for?**

Anthropic's Claude Enterprise case study on GitLab lists it as a medium-sized software company located in North America and calls it the leading AI-powered DevSecOps platform. According to that case study, GitLab adopted Claude for Work, with Claude Enterprise named as the product, for three stated purposes: to let teams create high-quality content, to give them deeper insights from data, and to speed up sales cycles. The case study covers internal use by GitLab's own staff, alongside the company's earlier use of Anthropic's API in its products.